Some Claude Platform features keep running with their data under Anthropic's key after an organization supplies its own, and **Settings** can switch off some of them, though not all. Profile pictures, email addresses, and names of the organization's users are data of this kind. So are the specific records that Anthropic can preserve, which is limited to three narrow cases. Neither account data nor preserved records are covered by CMEK (customer-managed encryption keys).